In the `review-issue` command of Anthropic's claude-cookbooks repository, the example Proposal Decline Response encourages the author of a declined cookbook proposal to consider three questions:

```
- What specific Claude API features are you showcasing?
- How is this differentiated from existing documentation?
- Can users run this self-contained without external dependencies?
```

The first concerns the API features on display, the second concerns overlap with existing documentation, and the third concerns external dependencies.